**Q: One of our groups can't have Claude Code until an internal review is finished. Does that mean we drop them from the Claude Enterprise rollout?**

No. Schedule that group's grant for later, using the approach called "phased in behind a review." It applies when a constraint, which is the second half of your rollout objective, means a group has to wait for a surface (a place members use Claude, Claude Code being one) until a review clears. You leave the surface off that group's role for now and add the grant once the review is done, at which point the group gets it. While the group waits, your constraint remains intact.